A custom tool in Claude Managed Agents (beta) can revert to `always_allow` after an update to its agent or session. The reset happens when the tool's definition in the request leaves out its permission policy. Resending tools that were previously read calls for the same care, since the policy may be missing from the request that gets built. Verify that every custom tool entry carries `permission_policy` before sending the update.